**Q: OK, so important stuff goes at the top and bottom of my prompt to Claude. Is that the whole trick, or is there more to learn?**

Placing key instructions at the beginning and end of the context is the starting point, not the ceiling. As you get more fluent, you will find more sophisticated ways to structure context. They involve using where information sits in the context window, deciding what to include versus cut, and keeping critical instructions from sliding into the dead zone. The dead zone is the middle of a long context, where large language models are more likely to miss things. All of these techniques share one goal: making it obvious to Claude what you actually need.